**Loading a local plugin for a single Claude Code session**

A developer who wants Claude Code to pick up a plugin from a directory on their machine, for just one session, does it with a flag named `--plugin-dir`. Administrator policy still ranks above that copy. If the organization's managed settings contain an entry under the same name, the managed entry overrides the version that `--plugin-dir` loads from the local directory.